**Advice column: "My tools must run in order. Do I have to turn parallel calls off?"**

*My deployment tools build, upload, and restart, in that order. Claude sometimes requests two of them in one response. We use the Messages API on Amazon Bedrock and are considering Managed Agents.*

You are seeing parallel tool use, which is on by default in the Messages API. It has the status Available for all models on Amazon Bedrock, as it does on Amazon Bedrock (bedrock-runtime), the Claude API, Claude Platform on AWS, Microsoft Foundry, and Claude Models on Google Cloud (Anthropic managed and Google managed).

You have two options. One is to set `disable_parallel_tool_use: true` inside the `tool_choice` object. With type `auto`, Claude then calls at most one tool per response. With `any` or `tool` it calls exactly one, and models without forced tool use return a 400 error for those two types.

The other is to leave it on and control the order yourself. Run the requested calls sequentially, stop at the first failure, and return a `tool_result` with `is_error: true` for every call you didn't run. That strategy is your choice for deployment tools like yours, and it is required for the computer use and browser use tools.

Weigh Managed Agents carefully. Parallel tool use is always on there, so the off switch exists only in the Messages API. Its support is in beta for all models and is listed for the Claude API, Claude Platform on AWS, and Claude Models on Google Cloud (Anthropic managed). For Amazon Bedrock, Amazon Bedrock (bedrock-runtime), Claude Models on Google Cloud (Google managed), and Microsoft Foundry, only the Messages API is listed.